The instruction "verify twice" was one of the legacy patterns that Anthropic added to a clean system prompt in its support-desk prompt-audit evaluation, a set of 44 deterministically graded tickets run in early August 2026. On Claude Opus 5, taking it back out reduced the cost per ticket by a third. A second instruction, "be maximally thorough," saved almost as much when it was removed. Both are typical of prompts written for Claude Opus 4.8 and Claude Sonnet 4.6.